**`/plugin install <plugin>` and the `userConfig` dialog**

`/plugin install <plugin>`, typed in a Claude Code session, can open a configuration dialog for the options a plugin declares under `userConfig`. The dialog opens when an option meets three conditions together: it is marked `required`, it has no `default` value, and it isn't set yet. Installing from the Discover tab in `/plugin` follows the same rule.